**With `strict: true` on my tool, can I delete my input validation? One parameter is a string with a length cap.**

Keep that check. Strict tool use, one of the two structured outputs features in the Claude API, guarantees schema validation on tool names and inputs, but it has a known gap: the API doesn't enforce string lengths, and it doesn't enforce some nonstandard JSON Schema keywords either.

That means a tool input can arrive with a string longer than the cap in your schema. Measure it in your tool handler before acting on it, and do the same for any rule you expressed with a nonstandard keyword.

JSON outputs (`output_config.format`) share this gap, so values in Claude's JSON response need the same checks in application code.